**We run two viewers on one Managed Agents session. If the second joins late, will it catch up on the partial text the first one has already seen?**

No. Live-preview deltas in Claude Managed Agents (beta), the `event_delta` events carrying partial assistant text, are never replayed. Each one goes only to a connection that opted in with the `event_deltas[]` query parameter, and only while that connection is open.

Your late viewer won't pick up the remainder of the partial text either. A connection opened after a model request has started receives no deltas at all for that in-flight event, so it sees the text when the buffered `agent.message` arrives. The same rule covers reconnecting after a drop, and it applies equally to the session-level stream (`GET /v1/sessions/{id}/events/stream`) and to each thread stream (`GET /v1/sessions/{sid}/threads/{tid}/stream`).